On a campus high-performance computing system, a doctoral student's scoring batch keeps getting cut off before it finishes, and he is guessing at how much time and memory to request. For Slurm sites, the Binder Gauntlet cluster guide in Anthropic's anthropics/life-sciences repository uses `sacct` to show why a job ended:

```
sacct -j <id> --format=State,Elapsed,MaxRSS
```

If the state is `TIMEOUT` or `OUT_OF_MEMORY`, the troubleshooting table's likely cause is that `--time` or `--mem` in the batch script is too small for the batch. Its advice is to time one small batch first, size the requests from that measurement, and split the batch. The guide also says to check the time format that the site expects.